Six kinds of business and work questions are matched to six skills, each a named component meant for one kind of request. Hiring goes to `hire-someone`, customer acquisition to `get-customers`, raising money to `fundraise`, judging numbers to `evaluate-metrics`, prioritizing features to `choose-what-to-build`, and general advice to `ask-how-others-handle-this`. All six appear as included in the claude.com marketplace listing for the SuperMe plugin.